A developer on an insurer's data team wants to add a public dataset that the plan's fraud screening doesn't load yet, and she isn't sure which file describes how datasets get in.

In the fraud-detection skill of the anthropics/healthcare repository, three files divide that job. REFERENCE-DATA.md is the map for three situations: the download script `fetch-reference.js` fails, a data source moves, or a table is needed that isn't wired yet. It lists which tables feed which detectors and where each dataset comes from. The full ingest spec for each source, meaning the definition of how it is fetched and loaded, lives in `SOURCES` inside `scripts/fetch-reference.js`. CSV quirks of individual sources are recorded in `scripts/CLAUDE.md`.

She would start with REFERENCE-DATA.md for orientation, study the existing entries in `SOURCES`, and check `scripts/CLAUDE.md` for CSV oddities.